On an Enterprise plan, the spreadsheet built into Claude starts switched off and stays that way until it is enabled in Organization settings > Artifacts. On a Team plan it is on by default. The feature is Claude Sheets, a beta that Pro, Max, and Ultra subscribers can also use. Having Claude build or change a sheet draws on the plan's usage limits, just as other work with Claude does.